**Why history needed a manual merge on Windows in Claude Code 1.0.68**

Windows users of Claude Code who upgraded on or after August 4, 2025 might have found a new entry created for their project, and bringing the history field across was a manual merge, done only if desired. This was a possible side effect of version 1.0.68, which improved how Windows checked permissions for allowed and denied tools and for project trust. The file holding those project entries was `.claude.json`.